Staff at a marketing agency are often logged in to several Google accounts in their browser. When they sign in to the desktop app, some pick a personal account by mistake, and the office manager keeps emailing reminders about which one to choose.

For in-app Google sign-in, Claude Desktop on 3P with Google Cloud's Agent Platform (formerly Vertex AI) offers `inferenceVertexOAuthLoginHint`, a string key available since version 1.12603.0. It pre-fills Google's account chooser and forwards users to the organization's federated identity provider (IdP). Inside the value, `{username}` expands to the OS login name, so one setting serves everyone.

If the agency's work addresses match each person's computer login, the administrator could set the value to:

```
{username}@example.com
```

A designer who logs in to her computer as `mlopez` then gets `mlopez@example.com` as the hint.